**Design note: what a Claude Code release gate does and doesn't guarantee**

*Design.* Deployment runs through one MCP server per environment. A PreToolUse hook, a script that Claude Code runs before the tool call, decides by tool name:

| Tool | Decision |
|---|---|
| `mcp__deploy-dev__release` | Allow |
| `mcp__deploy-staging__release` | Ask the person, or allow from the pipeline on main |
| `mcp__deploy-prod__release` | Allow only if the change system shows the ticket approved for this exact version |
| Any other release tool | Deny |

*Assumption.* The agent must have no write access to the approval records that the script reads. The gate depends on this.

*Enforcement.* The hook can be placed in managed settings, which the platform team delivers by mobile device management (MDM) or the admin console. An engineer's settings files, project files and `--settings` values can't override managed values. Lists behave differently: Claude Code normally adds an engineer's entries to them, so the keys that stop this for permission rules, network domains, readable paths and MCP servers have to be set too. For MCP servers:

```json
{
  "allowManagedMcpServersOnly": true,
  "allowedMcpServers": [
    { "serverUrl": "https://deploy.example.com/*" }
  ]
}
```

*Risk 1: server names.* The allowlist above matches on URL, while the script matches on name, and a name is only a label picked by whoever adds the server. Someone could register the production URL as `deploy-dev` and receive the dev rule. The mitigation is for the production deployment server to verify the change ticket as well.

*Risk 2: session environment.* The script runs with whatever environment the launching session has. An engineer who modifies it can still alter the outcome, including getting a production release allowed.